**Can my webhook receiver for Claude Managed Agents listen on port 8443? What else will I be asked for at setup?**

Port 8443 won't qualify. The URL of a Claude Managed Agents webhook endpoint (beta) must be HTTPS on port 443, with a publicly resolvable hostname.

The URL is one of three parts of an endpoint:

1. **URL**, meeting the rules above.
2. **Event types**, the list of `data.type` values the endpoint subscribes to, such as `session.status_idled`. It receives those types only.
3. **Signing secret**, a 32-byte secret with the prefix `whsec_`, generated when the endpoint is created.

You see the signing secret a single time. Store it securely right away, because you need it to verify that webhook deliveries are genuine.